**Keeping Claude's responses in view and opening Claude from an empty VS Code window**

Someone who wants a useful answer from Claude to stay visible while working in VS Code can save it to the Bookmarks side panel. Someone in a window without any open file can start Claude from the status bar item labeled "✻ Claude Code", which shows in all windows. Both came to the Claude Code VS Code extension in release 2.1.286, dated September 30, 2026.